When a scan run by the Claude Security plugin for Claude Code reaches delivery, the workflow's findings still have to become a written report, `CLAUDE-SECURITY-RESULTS.md`. That job falls to the agent called the Security Lead, and the instructions it follows are kept in a file meant to be loaded at that stage and not before. The file is `report-spec.md`, found under `plugins/claude-security` in the anthropics/claude-plugins-official repository on GitHub.